Four deliverables are expected when Claude advises on a Zoom architecture. It should give a single recommended path, name the minimum supporting components, state the hard constraints and tradeoffs, and identify the immediate next implementation step. These outputs are specified by choose-zoom-approach, a skill in the partner-built Zoom plugin in Anthropic's knowledge-work-plugins GitHub repository.